**The Auto Dialer reference in the Zoom plugin**

The Zoom plugin is a partner-built Claude plugin for planning, building and debugging Zoom integrations. It lives in the GitHub repository anthropics/knowledge-work-plugins. Its rest-api skill contains a reference file, `references/auto-dialer.md`, which describes itself as the authoritative endpoint inventory for Auto Dialer. An endpoint inventory is a list of the HTTP methods and paths that an API offers, and this one mirrors the official Zoom API Hub OpenAPI document for the Auto Dialer product area.

The methods and paths in the file are generated from the official Zoom API Hub `paths` object. The file names the canonical OpenAPI JSON as https://developers.zoom.us/api-hub/auto-dialer/methods/endpoints.json, and it gives `https://api.zoom.us/v2` as the base URL of the Zoom Auto Dialer API.

Three numbers describe the size of the inventory. There are 14 endpoint operations, where an operation is one method applied to one path. Those operations are spread over 8 path templates, which are paths that may contain placeholders such as `{callListId}`. They are grouped under 3 tags, the labels that sort operations by subject:

| Tag | Operations |
|---|---|
| Call History & Reporting | 2 |
| Call List Management | 5 |
| Prospect Management | 7 |

Prospect Management accounts for half of the 14 operations. Operations outnumber path templates because several paths accept more than one method.